Some state survives on an Anthropic Python SDK message thread (beta) after an automatic resume fails or you leave its stream. The call's container stays, and so do its `system` and `tools` when that call was the one that created the thread. A container started by the call should be reset ahead of the next attempt: `container` becomes `None`, or only `{"skills": [...]}` where skills are present. That change is made with `thread.update()`.